Has Anthropic banned or restricted one of your end customers on the Claude API? From October 21, 2026, the answer was visible on that customer's user profile, the record that tells Anthropic whom a request is for, in the new `enforcement_actions` and `enforcement_status` fields. Finding every profile under a restriction or ban that was still open meant listing profiles with the `enforcement_status[]` filter, which was introduced alongside those fields.